A translation service has an existing Claude Platform workspace on Legacy Zero Data Retention (ZDR) and is giving it a first Amazon S3 bucket. The lead developer wonders whether Anthropic will hold more of the workspace's data during the gap between saving the change and files appearing.

The gap is real. Customer-owned storage, part of Enterprise Frontier Safeguards (EFS, in beta), doesn't take effect right away. In the general case, a workspace's Sealed Safety Data might go to Anthropic-managed storage until it does.

This workspace falls under an exception. On Claude Platform, when an existing workspace on Legacy ZDR gets its first bucket, Anthropic retains no more of that workspace's data than on Legacy ZDR until the change takes effect. The exception is stated for Claude Platform, an existing Legacy ZDR workspace, and its first bucket. In the Admin API, attaching the bucket moves such a workspace to EFS.